**App's finished. How do I trigger the checks in Agent SDK Dev?**

Ask Claude in plain words. With the Agent SDK Dev plugin, the request to make after development is:

```
Verify my Agent SDK application
```

That request runs comprehensive checks on your Claude Agent SDK application, and you receive a detailed report with recommendations. It works differently from project creation, which the plugin starts with the slash command `/new-sdk-app`. The checks are carried out by the plugin's verification agents, which examine things such as SDK installation, environment setup and error handling.